**Q: I thought grading always needs an answer key. Real user requests to my Claude app don't have one, so how could I score them?**

Use an LLM judge. That's a second model that scores each answer against a rubric, a set of written rules. It sees only the input, Claude's answer and the rubric, so it doesn't need expected answers, which live traffic lacks. For an app that reads project reports, the judge would get the report, Claude's answer and the rules. This makes it practical to grade a nightly sample of real requests. Don't hand the job over entirely, though: read a few answers yourself now and then, because a judge needs checking by a person too.